**Comparison: auditing one Etsy listing versus optimizing many**

SEO Optimize Listing for Etsy, a plugin in the Claude marketplace, can be used on one Etsy listing or on a whole group. Two of its skills show the two ends of that range, and they differ in what they produce as well as in how much they cover.

| | `check-listing-seo` | `optimize-many-listings` |
|---|---|---|
| Scope | One listing | Many listings in one go |
| Result | Advice on what to fix first and why | Improved titles, tags and descriptions |
| Rewrites listing text | No | Yes, with a preview and approval before Etsy |
| Intended request | Check, audit, score or review a listing, or explain why it is not found | Optimize several listings, a shop section or the whole shop |

The first skill is diagnostic. It looks at a listing's SEO, meaning its search engine optimization, and reports a priority along with the reason for it, leaving the listing as the seller wrote it. A seller who asks why one particular item does not turn up in search is making the kind of request that it is meant for.

The second skill edits. Someone who wants an entire section of a shop reworked would use it, and would see a preview and give approval before the changes reach Etsy.

That approval step agrees with a statement that the marketplace page makes about the plugin as a whole: "You approve every change."